**Why an Agent SDK agent picks up CLAUDE.md and settings files**

An agent built with the Claude Agent SDK may load CLAUDE.md files and custom commands even though its code never mentions them. It can likewise read `.claude/settings.local.json`, `.claude/settings.json`, and `~/.claude/settings.json` without being pointed at those paths. All of these belong to the filesystem settings that the SDK loads by default, and the cause is a `query()` call that leaves out the `settingSources` option.